An engineering director is writing a memo on whether AI coding assistants become everyday tools or remain something a few enthusiasts try. He wants one company's figures for both output and uptake. Anthropic's case study of Satispay, the Italian payment network, reports two. More than 75% of the code committed to Satispay's repositories each month was generated with Claude. Adoption of Claude Code, Anthropic's coding tool, was above 90% of Satispay's engineers. The numbers answer different questions: the first measures the share of committed code, and the second measures the share of people using the tool. In his memo he should attribute both to Anthropic's case study and keep them as lower bounds, "more than 75%" and "above 90%," since that is how they were reported.